**Running frontline operations in natural language**

Reviewing applications, matching criteria and routing candidates by fit is the work of Claude-powered automated screening on Fountain's workforce management platform, as Anthropic's case study describes it. On the same platform, people can use natural language to set up, operate, optimize and support frontline operations, with Claude coordinating what the specialized agents do. The orchestration agent that offers this is called Fountain Copilot.